**Q: Raw HTTP example for measuring preserved-thinking drops on the Claude Messages API?**

Post to `/v1/messages` with the beta header and the `block_binding` object inside `thinking`:

```http
POST /v1/messages
anthropic-beta: thinking-binding-controls-2026-08-01

{"model": "<the target model>", "max_tokens": 4096,
 "thinking": {"type": "adaptive", "block_binding": {"prefix_mismatch_behavior": "drop_block"}},
 "system": ..., "tools": [...],
 "messages": [ ...the full history with thinking blocks replayed verbatim... ]}
```

Fill in a target model that has preserved thinking, meaning it checks replayed reasoning against the earlier conversation; Claude Fable 5.2 is one. The `messages` array must hold the full history with every thinking block replayed verbatim. With `drop_block`, a block whose preceding history changed is removed and reported in the response rather than failing the request.